# Troubleshooting: membership in Claude or Claude Console doesn't match the IdP

Mismatches between an Identity Provider (IdP) and a Claude or Claude Console member list can be the expected behavior of the provisioning mode in use. Group mappings, mentioned below, tie roles and seat types to IdP group membership.

**A colleague has SSO access but never became a member.** Check whether the organization is still on Invite only, the default. In that mode single sign-on access adds nobody. An existing member has to invite the person, and removals and role or seat changes are manual too.

**Everyone who joined has the User role.** That is how Just-in-time (JIT) provisioning works without group mappings. People assigned to the Anthropic IdP app join at first login as User, each consuming an available seat, and an admin adjusts roles and seat types by hand.

**A person removed from the IdP app is still listed.** Under JIT they can no longer log in, yet their entry remains until they attempt a login or are removed manually. With JIT plus group mappings, users who lack group access are treated the same way.

**A group change didn't update someone's role.** JIT with group mappings applies role and seat type changes at the user's next login. If the user belongs to several mapped groups, they receive the highest-permissioned role among those memberships.

**Updates and removals should happen without anyone logging in.** SCIM directory sync with group mappings does this, on Enterprise plans and eligible Console organizations but not Team plans. Members of at least one mapped group are provisioned automatically with the appropriate role, and only into the organizations under the parent organization where that group is added. Role and seat type changes follow group membership automatically, and revoking group access removes the user.